On the first Monday of each month, Gareth has to tell the owner of a chain of language schools how the Bing ads did. The owner doesn't read dashboards and asks the same two things every time: whether they hit the target and whether it beat last month.

The `microsoft-results-recap` skill writes this kind of summary. It belongs to Microsoft Ads Skills by PaidSync.ai, a plugin listed in the Claude marketplace, and it produces a plain-words recap of Microsoft Advertising (Bing Ads) results for a week or a month. The recap reports spend, clicks, conversions, cost per conversion and revenue, setting them against target and against the period before. Those two comparisons answer the owner's two questions. If the owner later wants updates more often, the same skill covers a single week.